**Planning Memo: Sizing the Move to `anthropic` Python SDK 1.x**

To the team that owns our Python services calling the Claude API: a major version number often signals a rewrite, and this memo explains why the jump from 0.x to 1.x of the `anthropic` package should not be budgeted as one.

*Size of the change.* The 1.x line was designed to sit close to the final 0.x release. Methods were not restructured, and nothing obliges us to adopt a new coding pattern, so the estimate needs no line for redesigning how we call the SDK.

*Where code edits come from.* API surface that had been deprecated for a long time, yet still shipped in 0.x, is gone in 1.x. The Text Completions API, reached through `completions.create`, is one such removal. A service that left deprecated surface behind long ago has less to change than one that kept relying on it, so estimate each repository on its own.

*Where infrastructure edits come from.* Version 1.x needs Python 3.10 or newer. A repository that still declares 3.9 as its floor, whether in `requires-python`, CI configuration, `tox.ini` or a `Dockerfile`, has to raise that floor as part of the work.

*What to estimate against.* The SDK's own repository contains `MIGRATION.md`, which is the authoritative list of changes between 0.x and 1.x. Build each estimate from that file. Where a wiki page, a checklist or this memo says something different, `MIGRATION.md` wins, and the person who finds the disagreement should record it in the upgrade report.